A vault in `northcentralus` or `eastus2` is the one to use for the lowest latency with Claude's customer-managed encryption keys (CMEK) on Azure Key Vault. CMEK lets Claude Platform or Claude Enterprise use a key that you create in your vault and give Anthropic access to. Either of those two Azure regions offers the latency advantage.